By default, a self-hosted Claude Managed Agents server writes text logs at `info` level and above, and leaves out the error messages of `4xx` and `5xx` responses. For JSON output, set `logging.format` (`CMA_LOGGING__FORMAT`) to `json`. To move the threshold, set `logging.level` (`CMA_LOGGING__LEVEL`) to `debug`, `warn`, or `error`. To see those error messages, change `logging.errors` (`CMA_LOGGING__ERRORS`) from `false` to `true`, knowing that values sent by clients can then appear in the log as part of a message.